A repository maintainer in the Model Context Protocol (MCP) project reviews a submitted write-up for an official optional capability. It reads like a blog post, with phrases such as "servers probably want to" and no version.

The write-up does not yet match what SEP-2133, created on 2025-01-21, calls an extension: a versioned specification document within an extension repository, which is a repository with the `ext-` prefix in the modelcontextprotocol GitHub organization. The `oauth-client-credentials` specification in `ext-auth` is an example.

Two wording rules apply to official MCP extensions. Their specifications MUST use the same language as the core specification, meaning BCP 14, RFC 2119 and RFC 8174. They also SHOULD be worded as if they were part of the core specification. The maintainer asks the author to rewrite it accordingly and to check the current MCP specification, since SEP-2133 is a historical record.